Events that a Claude Managed Agents session emits before its stream is opened never appear on that stream. A TypeScript client that sends its message first and subscribes second can miss the start of the agent's response. Reversing the order avoids the gap: call `client.beta.sessions.events.stream(session.id)`, and only afterward post the `user.message` through `client.beta.sessions.events.send`. This ordering is called the stream-first pattern.

```typescript
const stream = await client.beta.sessions.events.stream(session.id);
await client.beta.sessions.events.send(session.id, {
  events: [
    { type: "user.message", content: [{ type: "text", text: "Review the auth module" }] },
  ],
});
```